The Runway Dev MCP is the part of the Runway Dev plugin, listed in the Claude marketplace, that connects to a user's Runway Dev account. Through that connection, a coding agent can do four kinds of things. It can inspect the models the project can use, including their input limits and prices. It can manage Model Router configurations and live-avatar resources. It can inspect task-routing decisions that have been recorded. And it can read the task error details that are available.